Technicians at an HVAC company keep arriving at empty houses. The dispatcher, Renée, thinks customers would be home if they heard beforehand when to expect someone and who it would be, but she has no time to message each one by hand.

The `appointment-reminders` component of Zapier for Home Services, a plugin in the Claude marketplace, does this task. It texts customers a reminder before their visit, and the message includes the arrival window and the technician. The details come through Zapier from the company's schedule, which can be in Jobber, Housecall Pro, ServiceTitan, ServiceM8 or Workiz. Renée's company schedules in ServiceM8, so it is covered.

She has a choice of timing. The component can send reminders once, which suits a single busy day, or it can run every evening so that reminders go out without her starting the task each time.